**Q: I've saved a skill in Claude. Is there a quick way to fire it off on demand, and am I required to set one up?**

There is, and it's optional. A skill is a set of written instructions that Claude opens when a job matches it. You can also give it a trigger, which is a slash command or a short phrase that runs the skill whenever you want. Claude Academy's AI Fluency for Scientists (beta) course suggests sending this in the chat where you made the skill:

```
Give this skill a short trigger, such as a slash command or a phrase, so that I can run it whenever I want. Tell me exactly what to type.
```

The last sentence asks Claude for the precise wording you will type to run the skill.